Being available and being under the customer's key are different questions on Claude Platform. A feature may go on working while Anthropic's key encrypts what it stores, and **Settings** offers a way to switch off some such features. Anthropic's key likewise encrypts the specific records that Anthropic can keep in three narrow cases, called preserved records. Both points hold for organizations using customer-managed encryption keys (CMEK).